**Zoom webhook logs: those are under Manage in the Marketplace portal, right?**

No, they are under **Logs**. According to the Marketplace reference in the Zoom plugin (a partner-built Claude plugin in Anthropic's knowledge-work-plugins repository), the **Develop** area of the Zoom App Marketplace developer portal has three sections, each with its own job. **Build App** is for creating new apps. **Manage** is for editing apps that already exist. **Logs** is for viewing API and webhook logs. To change an app you built earlier, open Manage, and to look at its API or webhook logs, open Logs.